**An unfamiliar variable in an inherited script**

Bogdan has taken over the token script for Claude Desktop on 3P from a colleague who left. One branch checks whether `CLAUDE_HELPER_MANUAL_RUN` equals `1`. He is writing a replacement and wonders whether to copy that check.

The script is a credential helper, the executable that Claude Desktop runs to get an inference token. `CLAUDE_HELPER_MANUAL_RUN=1` is a legacy variable, kept for scripts written before `CLAUDE_HELPER_CONTEXT` existed. Claude Desktop also sets it when `CLAUDE_HELPER_CONTEXT` is `setup-test`, the value for the in-app configuration window's connection test, so the old branch still fires during that test.

New scripts should branch on `CLAUDE_HELPER_CONTEXT` instead, which is set on every invocation. Bogdan's replacement uses it:

```sh
if [ "$CLAUDE_HELPER_CONTEXT" = "setup-test" ]; then
  echo "Running connection test" >&2
fi
```